Olga's Zoom login for a language school sends teachers out and back correctly, yet the final step never succeeds. Her return handler calls the same secret-making function she used at the start.

That repeated call is a common mistake named in the Zoom plugin's PKCE guide (Anthropic's knowledge-work-plugins repository). In PKCE, short for Proof Key for Code Exchange, `generatePKCE()` creates a random `code_verifier` and its SHA256 hash, the `code_challenge`, which Zoom stores during authorization. Calling it again in the OAuth callback yields a new verifier that will not match the original challenge:

```javascript
// WRONG
app.get('/callback', async (req, res) => {
  const { code_challenge } = generatePKCE(); // New verifier!
});
```

The callback must retrieve the stored original verifier:

```javascript
// CORRECT
app.get('/callback', async (req, res) => {
  const code_verifier = req.session.pkce_verifier;
});
```